**Q: My agent has no special skill tool, and the model just opens files. What wording should go next to the Agent Skills list?**

That setup is called file-read activation. The instruction block beside the skill catalog should tell the model to load the `SKILL.md` at the listed location with its file-read tool whenever a task matches a skill's description. It should also cover paths: resolve relative paths against the skill's directory, which is the parent of `SKILL.md`, and use absolute paths in tool calls.

```
The following skills provide specialized instructions for specific tasks.
When a task matches a skill's description, use your file-read tool to load
the SKILL.md at the listed location before proceeding.
When a skill references relative paths, resolve them against the skill's
directory (the parent of SKILL.md) and use absolute paths in tool calls.
```